**`created_at` and `badge_issued_at` in an Academy Enrollment**

`created_at` records when a member first enrolled in a Claude Academy course, and `badge_issued_at` records when the member's badge for that course was issued. Both are RFC 3339 timestamps, and `badge_issued_at` is null while the member has no badge. The fields appear on enrollments from the Claude API's List Academy Enrollments endpoint, available to Claude Enterprise organizations without HIPAA readiness enabled through an Admin API key with the `read:academy` scope.

```json
"badge_issued_at": "2026-12-08T18:04:10Z",
"created_at": "2026-12-03T16:20:00Z"
```